**The Claude Science desktop app's local folder**

The Claude Science desktop app keeps a local folder on the computer that runs it. The folder holds conversation history, project files and artifacts, saved memory, most settings, and stored credentials. Anthropic doesn't host this folder and doesn't sync it. Access to the standalone app ended on December 16, 2026 (January 8, 2027 for Enterprise), without deleting saved work.